**Q: I plan to key my connector table on `connector_display_name`, since that's the friendly unique name every row has. Any catch?**

Both assumptions are wrong for the Claude API's beta Get Connector Usage endpoint (`GET /v1/organizations/analytics/connectors`, Claude Enterprise plan, `read:analytics` scope). The field exists to label rows whose `connector_name` is an opaque id, and it is null in three cases: `connector_name` is already readable, the id cannot be resolved to one of the organization's connectors, or display-name resolution is not enabled for the organization. Display names are also not unique. Use `connector_name` as the stable key instead. Expect, too, that one connector may span rows, because its claude.ai usage can appear under a separate row with a readable `connector_name`.